**Authentication events**, a tab in the Claude Console, is the record of a workload's Workload Identity Federation token exchanges. For a workload that uses Idira Secure Workload Access (SWA), each exchange trades a JWT-SVID, the short-lived JWT carrying the workload's SPIFFE ID, for an Anthropic access token. If one of those exchanges ends in a `401` `authentication_error`, the tab states why, with reasons such as `jwt_issuer_mismatch`, `jwt_kid_not_in_jwks`, `match_subject_prefix` or `jwt_lifetime_too_long`. Each of these reasons has its own fix.